Someone inherits the code of a board-game rules helper and notices that the entry letting Claude read publishers' pages ends in a date-like number. Other snippets in the team's repository show different numbers, and it is unclear which to keep.

That suffix marks the version of Claude Platform's web fetch tool, which retrieves webpages and PDFs. Four versions exist:

- `web_fetch_20250910`: basic fetch.
- `web_fetch_20260209`: dynamic filtering only.
- `web_fetch_20260309`: dynamic filtering and cache bypass.
- `web_fetch_20260318`: the latest, with dynamic filtering and added response inclusion control for agentic workflows.

Dynamic filtering means Claude writes and runs code to trim fetched content before it reaches the context window. It needs Claude 4.6 and later models or Claude Mythos Preview. The version goes in the tool's `type`, shown here for the Python SDK and the Messages API:

```python
tools=[{"type": "web_fetch_20260318", "name": "web_fetch"}]
```

Microsoft Foundry deployments hosted on Azure support only `web_fetch_20250910`.